To choose which pieces of a document belong in a prompt for Claude, a retrieval-augmented generation (RAG) system can compare what the question means with what each piece, or chunk, means. It captures that meaning on both sides with text embeddings: lists of numbers that represent the meaning of a text. The technique is called semantic search, and RAG pipelines use it more often than any other approach for locating relevant chunks.